The tax-season-organizer skill in Anthropic's small-business plugin lays out a three-part procedure for an estimated-tax quarter that has already been missed, meaning the due date has passed with no payment against it. First, Claude is to name what was missed. Second, it is to show the catch-up amount separately from the going-forward amount. Third, it is to send the penalty question to the owner's accountant. These steps appear in the skill's calculation-assumptions reference file.